**An unexpected parameter in the login logs**

Kofi's authorization server rejects any request parameter that it doesn't recognize. After his manufacturing company connects its parts-catalog MCP server to Claude for Excel on Google Cloud Vertex AI, the logs show sign-in attempts refused over a parameter called `resource`.

The add-in sends it deliberately. When the Claude for M365 add-in on a third-party platform uses a connector's protected-resource metadata (the RFC 9728 document that names the authorization server), it takes that metadata's `resource` value and sends it as the `resource` parameter, as in RFC 8707. The parameter goes on both its authorization requests and its token requests, and the authorization server must accept it.

If Kofi's metadata has `"resource": "https://mcp.example.com/mcp"`, that value is what arrives. He changes the authorization endpoint and the token endpoint to accept `resource`, since fixing only one leaves the other request failing.